The Campaign Monitor plugin for Claude, which connects Claude to the Campaign Monitor marketing platform, lists these tools among others:

- `get_campaign_performance`
- `get_campaign_content`
- `get_campaign_screenshot`
- `audit_campaign`
- `call_get_api`

It also has four tools that concern subscriber lists and segments: `list_subscriber_lists`, `get_segmentation_capabilities`, `preview_segment` and `create_segment`. The remaining tools in its Claude marketplace listing have names that begin with `draft_campaign_`.